**The NDA Triage example workflow**

The NDA Triage workflow is one of the example workflows that Anthropic documents for its Legal Productivity Plugin. It begins when the sales team sends over a non-disclosure agreement (NDA) from a new prospect. Counsel then runs the triage command and pastes or uploads the NDA:

```
/triage-nda
```

The command classifies the agreement as GREEN, YELLOW or RED. What happens next depends on that color: a GREEN NDA is approved directly, and for a YELLOW or RED NDA, counsel addresses the issues that were flagged.